**Q: How do I get today's date into a Claude system prompt? Python SDK, web search tool.**

Build the system prompt as an f-string and format the date into it. The web search example in the Claude Cookbook "Tool choice" notebook (published May 15, 2024) does this in Python before calling `claude-haiku-5-5` with the Anthropic SDK:

```python
from datetime import date

system_prompt = f"""
Answer as many questions as you can using your existing knowledge.
Only search the web for queries that you can not confidently answer.
Today's date is {date.today().strftime("%B %d %Y")}
If you think a user's question involves something in the future that hasn't happened yet, use the search tool.
"""
```

The expression inside the braces inserts the current date when the string is built. Pass the result as `system=system_prompt` in `client.messages.create`, next to `tool_choice={"type": "auto"}` and the `tools` list that holds your `web_search` definition.